# Worked example: a parcel-tracking help desk on Claude Haiku 5.5

A shipping company runs three workloads on Claude Haiku 5.5, a model intended for high-volume, latency-sensitive jobs such as classification, extraction, and routing. It accepts all five effort levels and defaults to `medium`. Effort governs how much it thinks, and therefore its quality, latency, and cost.

**Routing inbound messages.** These requests are simple and numerous, which fits `low`, the fastest and cheapest level. Thinking is on by default and draws on `max_tokens`, so the team also disables it. Claude Haiku 5.5 allows that at `high` effort or below.

```python
client = anthropic.Anthropic()

response = client.messages.create(
    model="claude-haiku-5-5",
    max_tokens=4096,
    messages=[{"role": "user", "content": "Label as delay, damage or billing: My box arrived crushed."}],
    thinking={"type": "disabled"},
    output_config={"effort": "low"},
)
```

With `xhigh` or `max` in place of `low`, this Python request would return a 400 error. At those levels, omit `thinking` or send `{"type": "adaptive"}`.

**Investigating lost parcels.** This agent has a long prompt and strict rules. At `low`, Claude Haiku 5.5 is more likely to skip a search, stop early, or skip a check in long agent prompts. The team picks `high`, the level for longer agent tasks, knowledge work, and strict instruction following.

**Live chat that sometimes turns difficult.** Here the team wants to raise effort partway through. On supported platforms, a per-message `output_config` does that and preserves the prompt cache. It can't be combined with disabled thinking, because a per-message `output_config.effort` at a different level then returns a 400 error. The chat workload therefore uses adaptive thinking.